"We don't run Kubernetes, so are we stuck pasting API keys around?" The question comes from a solar installer whose quote generator calls the Claude API from cloud machines, a CI workflow and one back-office service registered in Okta.

Kubernetes is not required. Workload Identity Federation (WIF) takes a JWT from an identity provider you already operate and returns a short-lived Anthropic token. Its token sources include:

* **AWS:** STS web identity tokens.
* **Google Cloud:** Google-signed identity tokens from the metadata server.
* **Microsoft Entra ID:** Managed Identity (IMDS).
* **GitHub Actions:** the Actions OIDC token for CI workflows.
* **Okta:** service applications using the client-credentials flow.

In the Claude Console's **Connect workload** wizard, the first four have their own tiles and Okta uses **Custom OIDC**. This setup covers direct Claude API calls; reaching Claude through a cloud platform's own endpoint uses that platform's credentials instead.